Access to self-hosted Claude Managed Agents is granted on request. Contact your Anthropic account team to ask for it. People who belong to a Claude Console organization that already has access take a different path: they sign in to the Claude Console at https://platform.claude.com and switch to that organization.